The engagement and adoption endpoints of the Claude Enterprise Analytics API cover user activity, summaries, projects, skills, and connectors. Each returns a per-day snapshot for the date that you specify. These endpoints have a 1-day lag: a given day's data is typically available by about 13:00–13:30 UTC on the following day. Before that time, the most recent day that you can retrieve is usually 2 days before the current UTC date.